An effort sweep on the Claude API should span every level that the model accepts together with the `thinking` setting the code actually sends, and no others. Effort controls how many tokens the model spends, and the sweep tests levels on an eval. The span reaches in both directions from the model's default: levels above it belong in the test alongside levels below it. A higher level costs money, and what it adds per task counts against the application's cost limit.